`ZoomSDKShareRendererDelegate`, the example share renderer delegate in the partner-built Zoom plugin for the Zoom Meeting SDK on Windows, does some bookkeeping inside `onRawDataFrameReceived`. It returns early when the frame pointer is null, increments a frame counter, and logs every 30th frame. It also compares each frame's width and height with the last values it saw to detect resolution changes. The null check, counter and periodic log look like this:

```cpp
if (!data) return;

m_frameCount++;

if (m_frameCount % 30 == 0) {
    std::cout << "[Share] Frame " << m_frameCount 
              << " - " << width << "x" << height 
              << std::endl;
}
```